**Limiting the blast radius of a safety restriction on Claude Platform: possible?**

Two companies use Claude through our organization. I want trouble with one to stay away from the other.

**Answer:** Give each company its own user profile, which is how Anthropic tells one end customer's requests from another's, and send the matching profile ID on that company's requests. If the first company's traffic leads to a safety enforcement action, such as a restriction or a ban, the action can apply to that company's user profile instead of your whole organization. When it lands on the profile, the second company's requests are unaffected. Note the word "can": profiles make the narrower action possible, and the other customer is shielded in the case where the action applies at the profile level.